**Q: I spotted an OkCupid case in the privacy-legal plugin's currency watch. What was it about, and why is it listed?**

The case is FTC v. Humor Rainbow/OkCupid, from March 2026. The Privacy Currency Watch, a reference file in the privacy-legal plugin of Anthropic's claude-for-legal repository, reports that it treated undisclosed sharing of user data with a third party for AI training as a §5 violation. The file lists it among FTC enforcement trends and says to flag it in any DPA (data processing agreement) review or privacy policy review involving AI training pathways. The watch file was last verified on 2026-05-10 and is to be treated as stale, with each entry verified, once that date is more than 90 days old.